A developer keeps her team's Claude plugins in a GitHub repository and added it to claude.ai as a marketplace. She just pushed a fix and is considering removing and re-adding the marketplace to get the new version.

A lighter route exists. For a marketplace she added in claude.ai, selecting **Check for updates** pulls the latest from it. Because she added this one herself from github.com, she can also turn on **Sync automatically**. Removing the marketplace would have uninstalled its plugins, so the update control is the better choice.

Those controls don't govern every marketplace. Marketplaces that her organization syncs have a setting of their own, and Claude Code's own marketplaces use a separate auto-update setting.